On the Claude API, on Claude Platform on AWS, and on Claude Models on Google Cloud (Anthropic managed), a Claude Managed Agents session can let its agent respond to messages during running tool calls. This capability, async tools, is in beta on each of those platforms. Using it takes a beta header, the mechanism that gives access to features before they join the standard API, and the header value is `managed-agents-2026-04-01`.